Ticket T-1050 in the customer-support breakout of Anthropic's agent-sdk-workshop repository has a defined correct path for the support agent:

1. Look up the account.
2. Notice its `past_due` status.
3. Check the knowledge base article `kb-duplicate-charges`.
4. Explain that one $149 charge is the catch-up and the other is current, and issue no refund.
5. Add an internal note, which also flags the customer's unhappiness about the recent price increase as worth a CSM follow-up.